A solutions architect preparing a workshop on autonomous coding agents wants to see how someone told an agent to lay out a full-stack app before it wrote any features. The Canopy build plan does this. It is the file `prompts/canopy/BUILD_PLAN.md` in Anthropic's `riv2025-long-horizon-coding-agent-demo` repository, which was built for the AWS re:Invent 2025 demo and is now archived and unmaintained. It specifies a JIRA-like project management app.

The plan says the agent's `generated-app/` directory must be a monorepo using npm workspaces. There are five workspaces, each tied to a build phase:

- `shared`: Phase 1, the API contract
- `infrastructure`: Phase 2a, the CDK stack
- `backend`: Phase 2b, the Lambda handlers
- `frontend`: Phase 3, the React/Vite app
- `e2e`: Phase 4, end-to-end tests

The `shared` package is written first because both the frontend and the backend depend on it.